Dynamic workflows in Claude Managed Agents (beta) let an agent write a workflow, a program that runs many agents in the background as a workflow run. Enabling the `workflows` setting grants the ability to start runs and nothing more: the agent determines when one starts. You influence that choice with an instruction in the agent's system prompt. You can also create a session as you would with any agent, describe the work in a `user.message`, and ask for a run in that message. The feature needs the `multiagent_20261001` type, which Amazon Bedrock does not offer.